**Two side effects of detaching a bucket in the Console**

Expect two changes when a workspace quits writing Sealed Safety Data to your own Amazon S3 bucket. The workspace is no longer part of Enterprise Frontier Safeguards (EFS, a beta). And if you chose the **Anthropic managed** card, Anthropic Human Review is enabled again by default. The Claude Console control behind both changes is the card selection on the workspace's Data retention page: pick a card other than **Enterprise Frontier Safeguards**, then save.